**Should my app email a "please reconnect" link the moment a refresh returns `invalid_grant`?**

Hold that email until you've made two checks. On a Linked billing token refresh (Claude Platform OAuth, beta), `invalid_grant` means the refresh token can't be used now, and the response doesn't say why. Stop refreshing that customer at once, then check:

1. Is the customer's organization suspended? If so, the token works again after the suspension ends, so keep it and don't unlink.
2. Did every customer's refresh get `invalid_grant` at the same time? That points to a cause on your side, such as an archived workspace.

If neither applies, the token likely expired or was already used, the connection ended, or its workspace was archived, and you link the customer again.